**Q: How can I see when each revision of my agent was last updated? Claude Managed Agents, PHP SDK.**

Revisions are called versions: an update that changes an agent creates a new one. List them with `$client->beta->agents->versions->list()`, then iterate with `pagingEachItem()` to visit each version in the result:

```php
$versions = $client->beta->agents->versions->list($agent->id);
foreach ($versions->pagingEachItem() as $version) {
    echo $version->version, ' ', $version->updatedAt->format(DateTimeInterface::ATOM), "\n";
}
```

Two properties do the work here. `$version->version` identifies the version, and `$version->updatedAt` holds its update time. Calling `format(DateTimeInterface::ATOM)` on `updatedAt` turns that time into a printable string. The list call takes the agent's ID as its first positional argument.